PGA – Play Golf, an app in the Claude marketplace, is used for three tasks around golf lessons. A user can compare what different coaches offer, view when those coaches are available, and book a lesson at a time that fits their own schedule. The coaches it points to are PGA of America Golf Professionals, and the app's tagline is "Find a golf coach."